A translator keeps glossaries and drafts on her laptop and pastes them into an AI chat one passage at a time. Her business partner works in a different AI application, and both wonder whether an assistant could reach such files directly.

Model Context Protocol (MCP) servers fit this need. They extend what an AI application can do by giving it secure, controlled access to local resources and tools. In Claude Desktop, the translator can connect the MCP Filesystem Server so that Claude reads, creates, organizes and searches files on her computer, with her explicit permission for each action.

Claude Desktop is one of many clients, meaning applications, that support MCP. If her partner's application is MCP-compatible, the concepts she learns while connecting a local server in Claude Desktop apply broadly to that client as well.